Industry and sub-industry rank as the most valuable Apollo filter for finding look-alike companies, with employee count band second and location radius from the owner third. After those come technologies in use (counted only where they indicate fit), recent hiring activity, and, last, funding or ownership change. The ordering is described as rough and applies to this segment. It appears in the lead-finder skill of Anthropic's Small Business plugin, which also instructs Claude to collect contacts and signals during the same pass as the profile filtering.